A member object in the `data` array of List Workspace Members, a beta organization endpoint of the Claude API, shows four fields in the example 200 response: `type`, `user_id`, `workspace_id` and `workspace_role`. In that example the user ID begins with `user_`, the Workspace ID begins with `wrkspc_`, and the role is `"workspace_admin"`.

```json
{
  "type": "workspace_member",
  "user_id": "user_01WxYzAbCdEfGhJkMnPqRsTu",
  "workspace_id": "wrkspc_01AbCdEfGhJkLmNpQrStUvWx",
  "workspace_role": "workspace_admin"
}
```